**Q: Our monorepo has ended up with a few different HTTP clients over the years. It's untidy, but it isn't a security matter, is it?**

A: It is one, according to Anthropic's "Zero Trust for AI Agents" guide. The guide says most large codebases accumulate multiple libraries doing the same job, such as several HTTP clients or several JSON parsers, and that each one adds attack surface for no functional gain.

Its recommended audit is to point a frontier model at your lockfile and ask which dependencies overlap and what migration would look like. The guide describes this as typically a one-hour exercise that surfaces consolidation worth doing.